The retest rules for a Keycloak realm that accepts workload authorization grants from a self-hosted Claude Managed Agents deployment name three triggers:

- **A failed test:** Fix that check, then repeat every test.
- **Any upgrade:** Repeat the tests while no agent works.
- **A change to roles:** Repeat the role removal test, which removes each role alone from the test user and calls a tool that needs it.